**Forum answer: "My Entra token says `ver` is `1.0`. Do I redo my whole Claude API federation setup?"**

No. Most of your Workload Identity Federation configuration, which lets an Azure workload exchange a Microsoft Entra token for an Anthropic access token, survives intact.

You are seeing `1.0` because of the app registration that stands for the Claude API audience. Entra issues v1.0 tokens when that registration leaves `requestedAccessTokenVersion` unset, as a reused registration may do. With `api.requestedAccessTokenVersion: 2` you would get v2.0 tokens.

If you keep v1.0, adjust four things. Your issuer is `https://sts.windows.net/<TENANT_ID>/`. In the Claude Console's **Connect workload** wizard, pick **v1 (sts.windows.net)** under **Token issuer**. The `aud` claim is the identifier URI you passed as `resource`, so the federation rule's `audience` must follow it. The caller's client ID arrives in `appid` where you expected `azp`.

Take care with the first one. The issuer record's `issuer_url` has to be identical to `iss` in the decoded token, so the v2.0 form `https://login.microsoftonline.com/<TENANT_ID>/v2.0` fails against a v1.0 token. Key discovery needs no change, because the two URLs share a JWKS (signing key set):

```json
{
  "issuer_url": "https://sts.windows.net/<TENANT_ID>/",
  "jwks": { "type": "discovery" }
}
```

Only the two relevant fields of the issuer record appear above.

The `oid`, `sub` and `tid` values are the same across versions, so matches on them keep working. That includes `subject_prefix`, the rule field that matches `sub` alongside or instead of the `claims` map. With the full 36-character object ID in it, only that subject matches, because Entra `sub` values for these identities are canonical GUIDs of fixed length. This follows from Entra's subject format and is not how `subject_prefix` behaves in general.